For each new production, a regional theater's developer hoped to script the whole life cycle of Claude's Slack tool set: make it at casting, connect it to the show's channel, and destroy it after closing night.

The tool set is a Claude Tag Bundle, a named set of access with optional instructions for Claude, and its life cycle is split between claude.ai and the Claude Tag API. Organization owners and Claude Tag admins can create a Bundle in claude.ai, and claude.ai is the only place where one can be deleted. The API attaches a Bundle, detaches it and changes parts of it.

A workable plan has an admin create the Bundle at casting, the script attach it to the show's channel and detach it after closing, and the admin delete it in claude.ai. The API is in beta and open only to Claude Enterprise organizations.